**Q: I exported `ANTHROPIC_FEDERATION_RULE_ID`, but Claude Code keeps using my claude.ai account. What's missing?**

The likely gap is `ANTHROPIC_ORGANIZATION_ID`. Claude Code treats the Workload Identity Federation (WIF) variables as a credential source only when `ANTHROPIC_FEDERATION_RULE_ID` and `ANTHROPIC_ORGANIZATION_ID` are both set. With the pair in place, federation ranks above your claude.ai login. For the identity token exchange, Claude Code reads further WIF variables as well, for example `ANTHROPIC_IDENTITY_TOKEN_FILE`.

Keep in mind that a profile named in `ANTHROPIC_PROFILE` is checked before the federation variables, that a Claude Console API key saved by `/login` ranks above them, and that bare mode, Claude Desktop and cloud sessions don't read them.